**After moving self-hosted Claude Managed Agents from 0.18.0 to 0.20.0, the server won't come up. The only odd thing I can find is `OTEL_LOGS_EXPORTER=stdout`, inherited from a shared environment template. That ran fine for months, so surely it's not the cause?**

That variable is enough to block startup. Release 0.18.0 ignores `OTEL_LOGS_EXPORTER`, which is why the value was harmless until now. Release 0.20.0 acts on it and accepts only `otlp`, `console`, or `none`. With anything else, `stdout` included, the server doesn't start.

Unless you want to export the server log, unset `OTEL_LOGS_EXPORTER` for the new release. If you do want an export, pick an accepted value, and note that `otlp` sends the log to your OpenTelemetry collector, where its lines can identify people.